**Why can't I put a new `anthropic_workspace` and the Managed Agents resources for it in the same configuration?**

It comes down to when authentication happens. Anthropic's Terraform provider authenticates before it plans, and on the Claude API the credential determines the workspace. One `terraform apply` therefore can't both create a workspace and manage Managed Agents resources inside it.

Split the work into two configurations. The first creates the workspace and a Workload Identity Federation rule for it, applied with an organization admin login such as `ant auth login --profile admin --scope org:admin`. The second runs with a credential for the new workspace and holds the Managed Agents resources. Give the second configuration's provider block a `workspace_id` so it stops if the credential acts elsewhere.